**Decision guide: a connector is missing or fails during plan-payroll**

In Anthropic's Small Business plugin, the plan-payroll skill forecasts cash, drafts overdue-invoice reminders and prepares a payroll run, drawing on connected tools. Its instructions to Claude differ by which tool is unavailable.

**No ledger is reachable.** The ledger is MYOB, NetSuite, QuickBooks, Xero or Zoho Books, whichever the owner uses. Stop and say so by category, because the forecast is the foundation of the chain.

**A payment connector or the mail connector fails.** Name the one that failed and continue with the rest. The mail connector is Gmail or M365.

**The payroll system fails.** Move to the run sheet path instead of aborting. The run sheet is a validated, person-by-person sheet that the owner keys in, so the owner still has a payroll they can run.

**The run cannot be staged or synced into the books.** Blockers or missing write access can cause this. Say so in the Step 4 recap and deliver the run sheet plus the journal-entry summary for the bookkeeper to key in. The blocker check in payroll-prep, the skill that handles Step 3, decides which path applies.

**No payroll connector appears to exist.** Look for QuickBooks Payroll before concluding that there is no payroll source, since a business on QuickBooks often has it without having Gusto. If there really is none, that is not a blocker, because the run sheet is a designed path.

**The owner wants a tool that is not connected or listed.** Offer `build-connector`. It checks the connector directory first, connects through Zapier otherwise, and never hand-builds against a raw API. The connectors that plan-payroll names are "the tested paths, not a wall," and a newly connected tool joins as an optional connector under the same approval gates.